Someone who needs a passport photo or an ID photo, and who has a picture in their MegaScenes library, can have one made from that picture without the face being retouched. The tool for this is a plugin in the Claude marketplace called Passport & ID Photo, whose listing is found at claude.com/marketplace/plugins/passport-id-photo.